A platform engineer searches his proxy logs for the hash that reveals which admin-distributed configuration each Claude Code session loaded. His team's clients run v2.1.327 or later, which the feature requires, yet nothing shows up.

The header he wants is `x-claude-code-managed-settings-checksum`, a `sha256:` hash of a session's managed settings. At a custom `ANTHROPIC_BASE_URL`, or at the proxy in front of a Claude apps gateway (Anthropic's self-hosted gateway), it arrives once he turns it on with this variable:

```
CLAUDE_CODE_GATEWAY_HINT_HEADERS=1
```

Where he sets it matters: the variable belongs in an admin source of managed settings. With that in place, the proxy receives the checksum and he can use it to spot machines with stale settings. He should handle the hash as sensitive data and avoid treating it as a security control.